**Prompt evaluations as a supply of examples**

Prompt evaluations, which score the outputs a prompt produces, are a good place to find examples for a Claude prompt. Open the evaluation's HTML report and look for a response that scored well, ideally a 10 or otherwise your highest score. Copy both the input and the output of that response into the prompt as an example pair.